**I'm new to the Python SDK for Claude Managed Agents. Where does the spending limit go in `sessions.create`, and how do I check that it was applied?**

Pass it as the `budget` argument, next to the agent and environment IDs. This creates a session limited to $1.25 USD, where `client` is your SDK client and `agent` and `environment` were created earlier:

```python
session = client.beta.sessions.create(
    agent=agent.id,
    environment_id=environment.id,
    budget={
        "type": "limit",
        "max_list_cost": {"amount": "125", "currency": "USD"},
    },
)
print(session.budget.max_list_cost.amount)  # 125
```

The returned session carries the cap in `session.budget.max_list_cost.amount`. It prints `125` because the amount is in US cents. Managed Agents is in beta, and on Amazon Bedrock most session samples need changes, so read the Claude Managed Agents for Amazon Bedrock guide first if you run there.